**Testing a coding model on tasks that reveal the difference**

An evaluation made up only of single-turn edits covers the area where the gap to prior models is narrow, even though the results are good. Harder jobs show more: a feature that spans many files, a larger refactor, or a feature built end to end. Those are the tasks on which Claude Opus 5 is strongest. The model targets complex agentic coding and enterprise work, with particular strength in long-horizon agentic tasks.